**Limiting a field to fixed choices, and matching them safely**

A repair app needs the type of worker to be plumbing, electrical, heating or other. Its Python code should also compare the value without regard to case, because a model such as Claude Opus 5 might alter the capitalization:

```python
ticket = {"trade": "Plumbing"}  # a parsed reply
if ticket["trade"].lower() == "plumbing":
    print("Send a plumber")
```

The fixed set of choices comes from the JSON schema sent with Claude API structured outputs, where the string field carries `"enum": ["plumbing", "electrical", "heating", "other"]`.